**What basic info does each connector record give me? I want to tell directory installs from custom URLs and see which use our SSO.**

Each object that List Connectors returns (`GET /v1/organizations/connectors`, beta, Claude Enterprise only) includes:

- `type`: always `connector`;
- `id`: a tagged ID starting with `mcpsrv_`;
- `created_at`: when your organization added it;
- `name`: the display name, or null when it cannot currently be read;
- `installation_source`: `directory` if it came from a directory listing, `custom` otherwise;
- `directory_connector`: that listing, or null for a custom connector;
- `managed_auth`: whether managed sign-in through your organization's identity provider is on.

Use `installation_source` for the first question and `managed_auth` for the second, and make your code tolerate a null `name`.